**Which key do I need to fetch a plugin marketplace by ID?**

The Claude API's Get Plugin Marketplace endpoint (`GET /v1/organizations/plugin_marketplaces/{marketplace_id}`) takes two kinds of credential. One is an Admin API key carrying either the `read:plugins` scope or the `read:org_audit` scope. The other is a Compliance Access Key carrying the `read:compliance_org_data` scope.

The compliance route has a condition attached: `read:compliance_org_data` is accepted only while the Compliance API is enabled. Whichever credential you choose, the endpoint is part of the Plugins API, which is limited to Claude Enterprise organizations and is unavailable to Claude Console organizations or those with HIPAA readiness enabled.